While debugging a recipe assistant, a backend engineer logs everything that comes back from a streamed Claude reply. He finds many entries with no recipe text in them and wants to know what sequence to expect.

A streamed reply from the Messages API is a series of events, and only some carry text. They arrive in this order:

1. `message_start` opens the reply, with its content still empty.
2. `content_block_start` opens a content block, which holds one kind of content, such as text.
3. One or more `content_block_delta` events carry the text of a text block, a few words at a time.
4. `content_block_stop` closes the block. Any further block begins and ends the same way.
5. One or more `message_delta` events give details about the whole reply, such as the stop reason and the token count.
6. `message_stop` ends the reply.